**What benefits does Juro say you get from connecting its MCP server to Claude?**

Juro makes three claims in its Juro contracts listing in the Claude marketplace. The first is speed: it says that connecting the MCP server with Claude helps you agree contracts faster. The second is that the connection brings frontier AI into your contract repository, in Juro's words "the power of the world's leading frontier AI lab." The third is that business colleagues can work in their AI platform of choice. These are Juro's own statements about its product.